**Q: Medicare coverage rules in the anthropics/healthcare fraud-detection skill. Which detector, what data, from where?**

A: Detector D4, one of the skill's deterministic claim checks, uses them. The data is the Medicare Coverage Database's Articles, LCDs and NCDs, which map HCPCS codes to ICD-10 codes. It loads into the tables `article_x_*`, `lcd*` and `ncd_*`. The three exports, `current_article`, `all_lcd` and `ncd`, come from downloads.cms.gov:

```
downloads.cms.gov/medicare-coverage-database/downloads/exports/{current_article,all_lcd,ncd}.zip
```

Each is a zip nested inside a zip, handled by the fetch kind `mcd-coverage`, and the release cadence is rolling.